**The `customer-key-setup.md` template and its round trip**

`customer-key-setup.md` starts a round trip between a platform and its Enterprise Frontier Safeguards (EFS) customer on Claude Platform. The platform copies or downloads the template, edits it, and sends it out. The customer follows it to create a new key in their own AWS KMS, Google Cloud KMS or Azure Key Vault account and returns the key's details. The platform then registers the key with Anthropic, which uses it to encrypt certain data at rest.